The example usage for `anthropic_external_key`, the Anthropic Terraform provider's resource for an organization's CMEK external key config, declares an AWS KMS key. It names the resource `example_external_key` and sets only `provider_config`, inside which the `aws` attribute holds a `kms_arn`. The ARN shown is a sample value, not a real key.

```terraform
resource "anthropic_external_key" "example_external_key" {
  provider_config = {
    aws = {
      kms_arn = "arn:aws:kms:us-east-1:111122223333:key/abcd1234-5678-90ab-cdef-000011112222"
    }
  }
}
```